**`.claude/settings.local.json` in Claude Code**

`.claude/settings.local.json` is Claude Code's project local settings file, kept in the `.claude` folder inside a project. It applies to you alone and only in that one project. It has two purposes: personal overrides for a single project, and testing a setting before you share it with others. For example, `acme-app/.claude/settings.local.json` affects your `acme-app/` folder and none of your other projects.